**Zoom Video SDK, React Native: order of operations from startup to live session?**

The preflight runbook in the partner-built Zoom plugin for Claude (anthropics/knowledge-work-plugins) asks you to confirm this four-step lifecycle:

1. Initialize the SDK client/context and register the event listeners.
2. Generate or fetch the session token from the backend.
3. Join the session and establish the media streams.
4. Handle participant, media and control events while the session is active.

Listener registration sits in the first step, ahead of both the token and the join. The same runbook names a listener binding or ordering issue as one possible cause when media state gets stuck.